A bookkeeping assistant moves from its separate test app to its real one, and a pilot customer who approved paying for Claude usage during testing now gets 403 `user_profile_billing_not_authorized`. The request's profile and credential are correct.

In linked billing (Claude Platform OAuth, in beta), the next step is checking the connection status through the expected app. `not_connected` means the customer hasn't linked through this app. A link made through another app, including a test app, doesn't count, which explains this case.

`disconnected` means a connection existed and ended. Then `last_revoked_reason.type` in the status says why, and the profile shows as **Unlinked** on the User profiles page.

With either status, requests can bill only the developer, using `bill_to: "self"` in `billing_policy`, until the customer links through this app or links again.